**Tool call tracking in the Multi-Agent Research System demo**

SDK hooks, functions that intercept tool calls, track every tool call in the Multi-Agent Research System, the Python `research-agent` demo in `anthropics/claude-agent-sdk-demos`. Four things are recorded:

- **Who**: the agent that made the call, such as RESEARCHER-1 or DATA-ANALYST-1.
- **What**: the tool name, such as WebSearch, Write or Bash.
- **When**: the timestamp.
- **Input/Output**: the parameters and the results.